A Claude Managed Agents session that sits idle indefinitely after a dropped and restored connection may be deadlocked. The event stream has no replay, so a client that reconnects without catching up never answers a tool call that was pending when the stream fell. The answer owed depends on the call: custom tools expect `user.custom_tool_result`, while calls with `evaluated_permission` set to `ask` expect `user.tool_confirmation`. The events to look for in the session's event list are `agent.custom_tool_use`, `agent.mcp_tool_use` and `agent.tool_use`.